**What sql-queries covers**

The sql-queries skill, part of the data plugin in Anthropic's knowledge-work-plugins repository, states its uses in its description: "Use when writing queries, optimizing slow SQL, translating between dialects, or building complex analytical queries with CTEs, window functions, or aggregations." CTEs are common table expressions. The skill's dialect reference gives date/time syntax, string functions and performance tips for PostgreSQL, Snowflake, BigQuery and Amazon Redshift, among other dialects. Its PostgreSQL entry is headed as including Aurora, RDS, Supabase and Neon.